**Worked Example: A Customer Call with Claude's Voice Mode and Dictation**

Priya, an account manager on a paid Claude plan, has a customer call this afternoon. She uses voice mode, Claude's spoken conversation feature, for most of the day and finishes with dictation, which turns speech into text in the message box.

**Morning.** While making coffee, she opens voice mode on her phone and asks Claude to catch her up on today's email. Next she requests a briefing for the call from her calendar and CRM. Both requests depend on her plan: pulling from connected apps mid-conversation (email, calendar, docs, Slack) is available in voice mode on paid plans only.

**Before the call.** The customer has sent a dense proposal. Priya adds the document to the conversation and asks her way through it aloud, starting with what it says, moving to what it leaves out, and ending with where she would push back.

**After the call.** On a walk, she recounts the discussion in whatever order it returns to her, and Claude keeps track of the pieces. She talks through her next steps, makes up her mind, and asks Claude to sum up the plan.

**Back at her desk.** The voice conversation was saved like any other chat, so everything she discussed is there as text. She reopens it on her computer, presses the mic, says "List the decisions and action items from the call," and sends the message. On her phone, she would have tapped the mic, spoken, and tapped the arrow.

**Next week.** Because Claude can draw on memory and past conversations, she can pick up where she left off.